# How to move from Claude Haiku 3.5 or Claude Haiku 3 to Claude Haiku 5.5: IDs and tools

Claude Haiku 3.5 and Claude Haiku 3 are retired on the Claude API, on Amazon Bedrock, and on Claude Models on Google Cloud (Google managed). Messages API code that calls either one needs two layers of work to reach Claude Haiku 5.5.

**Step 1: make every change that a Claude Haiku 4.5 migration requires.** These come first. They include recounting tokens, configuring thinking, removing sampling parameters, and replacing assistant prefill.

**Step 2: swap the model ID.**

| Old ID | New ID |
|---|---|
| `claude-3-5-haiku-20241022` | `claude-haiku-5-5` |
| `claude-3-5-haiku-latest` (alias of the ID above) | `claude-haiku-5-5` |
| `claude-3-haiku-20240307` | `claude-haiku-5-5` |
| `claude-3-5-haiku@20241022` on Claude Models on Google Cloud (Google managed) | `claude-haiku-5-5` |

On Amazon Bedrock, use the Claude Haiku 5.5 ID for that platform.

**Step 3: update the code execution tool.** If requests declare `code_execution_20250522`, the Python-only version, change it. Claude Haiku 5.5 takes `code_execution_20250825` or any later version.

**Step 4: update the text editor tool.** Integrations that use it should switch to `text_editor_20250728`, whose tool name is `str_replace_based_edit_tool`. This version lacks the `undo_edit` command, so look for any place where your code relies on it.

**Step 5: finish the remaining items.** Stop reason handling, trailing newlines in tool call strings, and prompts also need attention when the starting model is Claude Haiku 3.5 or Claude Haiku 3.